**Q: Our gateway pins MCP traffic to a replica using the `Mcp-Session-Id` header. If that header disappears, don't we have to invent a new sticky key?**

Often you don't. Under SEP-2567 (created 2026-03-11), Model Context Protocol proxies and gateways that route by `Mcp-Session-Id` do lose their routing key, but they only needed one because their upstream servers were stateful. If the upstream is stateless, sticky routing is unnecessary. The same holds if it migrates to explicit handles (server-minted IDs such as `basket_id`): the state key then travels in the tool arguments, and any replica can serve it from shared storage.

One case remains. A gateway that bridges HTTP to stdio by spawning one subprocess per session still needs a different correlation key.